**Running some plugin files and including others**

A platform engineer's Claude Code plugin holds two kinds of files: scripts that should be executed, and settings and report layouts that should be read into the prompt. He wants to know how to reach each kind from a command. The plugin-dev command-development skill uses `${CLAUDE_PLUGIN_ROOT}`, the environment variable that resolves to the plugin's absolute path, in both roles.

To run a script, it goes inside inline bash execution. To include a file's contents, it follows the `@` prefix:

```markdown
# Execute plugin script

!`bash ${CLAUDE_PLUGIN_ROOT}/scripts/script.sh`

# Load plugin configuration

@${CLAUDE_PLUGIN_ROOT}/config/settings.json

# Use plugin template

@${CLAUDE_PLUGIN_ROOT}/templates/report.md
```

The skill also shows a Node script taking the command's first argument, ``!`node ${CLAUDE_PLUGIN_ROOT}/scripts/analyze.js $1` ``, paired with `allowed-tools: Bash(node:*)` in the frontmatter so that shell access is limited to `node`.